**What does "qualified" mean in the ZDR status for Claude's strict tool use?**

It means strict tool use (`strict: true` on a tool definition, sent to `/v1/messages`) is eligible for zero data retention (ZDR), with caveats attached. Restrictions apply to Covered Models, so check whether the model you call falls in that group. As for what is kept: your prompts and Claude's outputs are not stored. The one thing cached is the JSON schema, for up to 24 hours since it was last used. These are the same terms that apply to structured outputs, because strict tools compile their `input_schema` through the same grammar pipeline.